**How to create a Claude Tag Bundle with curl**

These steps create a Bundle, the named set of access that Claude can use in a Slack channel or workspace, through the beta Create Bundle endpoint of the Claude Tag API.

1. **Get the right credential.** Use a scoped API key that is bound at the organization level; any other credential receives HTTP 403 `organization_level_scoped_api_key_required`. Creating a Bundle is a change, so the key needs the scope `write:claude_tag`. The scope `read:claude_tag` covers reads. A key that lacks the needed scope receives HTTP 403 `api_key_scope_missing`.

2. **Add the beta header.** Because the endpoint is in beta, the request must carry `experimental-claude-tag-2026-10-21` in `anthropic-beta`.

3. **Pick a name.** The body requires only `display_name`. It must be one line, not blank, and at most 200 bytes in UTF-8. It does not have to be unique among Bundles.

4. **Send the request.** Replace the placeholder name with your own:

```bash
curl https://api.anthropic.com/v1/organizations/claude_tag/bundles \
    -H 'Content-Type: application/json' \
    -H 'anthropic-version: 2026-10-21' \
    -H 'anthropic-beta: experimental-claude-tag-2026-10-21' \
    -H "Authorization: Bearer $ANTHROPIC_API_KEY" \
    -d '{
          "display_name": "display_name"
        }'
```

5. **Read the response.** A 200 response holds a `BetaClaudeTagBundle` object with `type` set to `"bundle"`, an `id` beginning with `capp_`, the `display_name`, and the date-times `created_at` and `updated_at`. The fields `description` and `instructions` are null when the Bundle has none. Keep the `id`, since another Bundle may carry the same name.